**The record for starting domain verification has no domain name**

Starting verification of a domain for an organization leaves an entry in the Claude Compliance API activity feed (`GET /v1/compliance/activities`), but that entry's schema offers no `domain` field to read. The entry is an `OrgDomainAddInitiated` object whose type is `org_domain_add_initiated`. Code that expects a domain name on every domain-related activity should treat this type differently. The activities for a verified domain (`org_domain_verified`) and a removed domain (`org_domain_removed`) do define `domain`, though it may be absent or null there.